**Reading and archiving tunnels in the Claude API**

To archive a tunnel through the Claude API, a developer sends a POST request to the tunnel's `archive` path with the required beta header:

```http
POST /v1/tunnels/{tunnel_id}/archive
anthropic-beta: mcp-tunnels-2026-06-22
```

Fetching a single tunnel uses `GET /v1/tunnels/{tunnel_id}`, and listing tunnels uses `GET /v1/tunnels`, each with the same header. These operations are named Archive Tunnel, Get Tunnel and List Tunnels. They belong to the Tunnels API, a research preview that can change with no deprecation period.